Entries in `fallbacks` accept a fixed set of five fields under server-side fallback, the Claude API beta for retrying refused requests on other models: `model`, `max_tokens`, `output_config`, `speed` and `thinking`. An entry that sets a field reserved for the request itself triggers a 400 `invalid_request_error`, and the message repeats the allowed set:

```text
fallbacks.{index}: '{field}' is not a supported field. Supported: model, max_tokens, output_config, speed, thinking.
```

Take the named field out of the entry.